# Review of a device profile change for Claude Desktop v5.11492.0

An administrator of a third-party (3P) deployment, where Claude Desktop uses the organization's own model provider, submitted this plan for the release of 2026-11-12:

```text
1. Choose Auto mode's check model in Code with CLAUDE_CODE_AUTO_MODE_MODEL
2. Keep inferenceModels; grey out models with availableModels
3. Add deploymentLogo now, update devices later
4. Leave autoUpdaterEnforcementHours and installedUpdateEnforcementHours without a number
5. Keep coworkTabEnabled, since its warning is gone
```

**Line 1: change.** A device's `CLAUDE_CODE_AUTO_MODE_MODEL` environment variable stopped counting in Code in this version. Use the new `autoModeClassifierModel`, which picks the model for Auto mode's built-in safety check in Code and Cowork. Actions that your provider reviews itself don't use it, and Claude Code chooses when it is unset.

**Line 2: change.** With `inferenceModels` set, an `availableModels` list in a Claude Code settings file, managed or not, no longer greys out models in the Code tab's menu. The exception is when Claude Code's managed settings name a policy helper.

**Line 3: reverse the order.** Update all devices before this key enters a device profile. It takes a PNG as a base64 `data:` URI and shows the logo beside the organization announcement.

**Line 4: acceptable, with one effect.** With no number, the update restart on macOS waits up to 72 hours while the keychain is locked, so that a saved provider API key still opens afterwards. Setting a number means that a locked keychain causes no delay.

**Line 5: change.** The release removed only the in-app deprecation warning about `coworkTabEnabled`, `chatTabEnabled` and `chatAdvancedFileAnalysisEnabled`, and versions 4.16336.0 to 5.1231.2 could still show it from November 17, 2026. The cutoff remained: versions from 4.16336.0 on were set to stop reading these settings at 12:00 PM PT on December 17, 2026.